On Claude Platform, User Profiles are records that an application can create, update and delete, and to which it can attribute its requests. Each Claude SDK has code for creating a profile and for attributing requests to it. Rules for User Profiles are documented for each cloud platform individually. An eligibility check is also part of the topic, covering which customers are eligible for zero data retention.